**`sudo apt-get install --reinstall claude-desktop` after an interrupted update**

`sudo apt-get install --reinstall claude-desktop` puts back the version that a Linux device had before an interrupted update of the Claude Desktop on third-party (3P) offline package. You need it when your own apt repository no longer holds the new version. Otherwise, the scheduled daily update commands finish the interrupted update the next time they run. For the reinstall to work, keep the earlier version in your repository until every device has the new one.